**A text block, then an image block**

After a valid zoom request, Claude receives a sentence such as "Zoomed into (0,0)-(1325,233) of the image you see at 1325x777px: a 1325x233px region of the original, returned magnified to 2576x453px." That text gives the coordinates, view size, crop size and magnified size. The picture follows as a second block, where `zoomed` is the enlarged Pillow crop and `pil_to_base64()` encodes it:

```python
{"type": "image", "source": {"type": "base64", "media_type": "image/jpeg", "data": pil_to_base64(zoomed, "JPEG")}}
```

This pair is the tool result content built by `handle_zoom()` in the Claude Cookbook's Python zoom tool.